To estimate cost per session, the founder of a genealogy research app counts the tokens in everything `claude-fable-5-2` visibly returned and adds `thinking_tokens`. The total keeps landing below `usage.output_tokens` on sessions with many record lookups.

Progress updates can account for a gap like this. They are the notes Claude Fable 5.2 writes as `thinking` blocks between tool calls (beta, `thinking-display-updates-2026-08-18`). The text the Claude API returns is a summary, normally a sentence or two, but the note counts toward `usage.output_tokens` at its full length. It is also not part of `thinking_tokens`, so adding that number doesn't cover it.

The estimate should read `usage.output_tokens` from each response instead of rebuilding the figure from visible text and `thinking_tokens`.